`modernize-brief` is a command of the code-modernization plugin for Claude Code, published in the anthropics/claude-plugins-official repository. Its arguments are `<system> [target-stack]`. The command synthesizes everything in `analysis/$system/`, where `$system` is the first argument, into one file, `analysis/$system/MODERNIZATION_BRIEF.md`. That file is the phased Modernization Brief: a steering committee approves it, and the plugin's build commands execute against it. When the target stack is left blank, the command takes the one recorded in `analysis/$system/INTENT.md`, and failing that it recommends one from the assessment.

```
argument-hint: <system> [target-stack]
arguments: system target_stack
```